**My Managed Agents sessions are started by a deployment, so I never call session create myself. Am I locked out of budgets?**

You can still cap them. Deployments in Claude Managed Agents (beta) accept the same `budget` that sessions accept, and the deployment applies it to each session it starts. The object has the familiar shape, with the amount given in whole US cents:

```json
{
  "type": "limit",
  "max_list_cost": {"amount": "200", "currency": "USD"}
}
```

With that value, every session the deployment starts gets a $2 budget. Each of those sessions stops issuing new model requests once its list cost, meaning its consumption priced at public list rates, reaches the cap.